Terminology lookups, range tests, date tests and pattern tests on extracted clinical fields happen after extraction, in a validation pass run by the calling session, which executes each field's `check` and attaches what it finds. This is how Anthropic's clinical-note-extract skill, in the experimental Claude for Healthcare plugin, divides the work. Its per-note workers stick to reporting what the note says, through `value`, `span`, `unit`, `null_reason` and the assertion axes `presence`, `temporality` and `experiencer`.